An agent that should both reason and call tools gets the two capabilities from one Claude Messages API request. Suppose a Python program has a tool definition named `get_record`, a system prompt `SYSTEM`, and a `messages` list. It sends them to `claude-opus-5-6` together:

```python
client = anthropic.Anthropic()
client.messages.create(model="claude-opus-5-6", max_tokens=16000,
    thinking={"type": "adaptive", "display": "summarized"},
    system=SYSTEM, tools=[get_record], messages=messages)
```

The `tools` argument makes the lookup available, and the `thinking` argument passed beside it selects adaptive thinking.